An operations team runs a nightly job in which Claude crunches delivery-route data, and every failed run lands in the log as "script failed." They want to know which failures came from load, slow work or bad parameters. The code execution tool on the Claude API gives that detail in the `error_code` field of an error result.

Four codes are common to both sub-tools, `bash_code_execution` (shell commands) and `text_editor_code_execution` (viewing, creating and editing files):

- `unavailable`: the tool is temporarily unavailable.
- `execution_time_exceeded`: the tool call exceeded the maximum execution time.
- `invalid_tool_input`: invalid parameters were provided to the tool.
- `too_many_requests`: the rate limit for tool usage was exceeded.

Because either sub-tool can return any of the four, one handler can cover them. Logging the code with each failure lets the team separate a rate limit from a route calculation that ran too long.